The DevRev plugin for Claude works with four kinds of information held in a DevRev workspace: issues, tickets, enhancements and customer data. According to its listing in the Claude marketplace, the plugin can both query and update them. The listing words this capability as "Query and update issues, tickets, enhancements, and customer data."